**I keep hearing about the Indonesian legal platform that was presented at Code w/ Claude in Tokyo. Something on a national scale must have taken a team several months, right?**

Not according to the description of the session. The talk, given by Ilham Firdausi Putra of Pasal.id at Code w/ Claude 2026 Tokyo, is described as the account of a solo developer who used Claude Code to build a national legal platform for 280 million Indonesians in one week. The build took place at the Claude Code Hackathon. So by the description's account there was one developer rather than a team, and the time frame was a week rather than months. The session's title is "How I built a legal platform for 280 million people at the Claude Code Hackathon."